**How can I find out ahead of time which models are legal fallback targets?**

*I keep guessing and getting this 400 from the Claude API:*

```text
'{entry}' is not a valid fallback target for '{model}'. See this model's `allowed_fallback_models` on GET /v1/models/{model}.
```

Retrieve the requested model with `GET /v1/models/{model}`, sending the beta `server-side-fallback-2026-07-01`, and read `allowed_fallback_models`. Those are its permitted fallback models for server-side fallback.

Three mistakes produce this `invalid_request_error`. The `fallbacks` entry may name a model that isn't on the requested model's list. It may name the requested model itself, since a model can't be its own fallback. Or it may name a model that you can't access. Replace the entry with one of the permitted models.